**Briefing a case yourself, with pushback**

Whichever learning style a student picks in Anthropic's claude-for-legal Law Student Plugin, drill-me or explain-to-me, the brief remains the student's to write. The plugin offers a template in the format the student prefers and challenges the entries made in it. One kind of fill-in is allowed on a condition: once the case text has been pasted, the court's own words can be pulled into the slots. The README counts that as directing the student to the opinion itself, not as authorship on their behalf. The skill is `/law-student:case-brief [case]`.